**Why a sign-out affects other organizations and individual plans**

A person who belongs to two organizations and also has an individual Claude plan can lose their sign-in sessions and trusted devices in all three places after one organization acts. This happens because the action applies wherever the member uses Claude, not only inside the organization that requested it. The call responsible is Sign Out User in the Claude API, `POST /v1/organizations/users/{user_id}/sign_out`, a beta endpoint for Claude Enterprise organizations.